Trimming conversation history on the client is one way to send fewer input tokens to the Claude API, and both the cost guide and the cookbook from Anthropic offer recipes for it. Appearing in one of those recipes does not establish that an edit is valid, because they were not written to take preserved thinking into account. The authority to check before changing history is the Preserved thinking page.